A meal-kit company splits its Claude API traffic by department, and each department's config holds an ID beginning with `wrkspc_`. Asked to automate Claude's Slack setup for the marketing team only, a developer plans to scope the calls with that same ID.

That scoping has no effect in the Claude Tag API, the Claude Enterprise-only beta that manages Claude Tag in Slack. Claude Tag is a claude.ai product, unrelated to the Claude Console and to Claude Platform organizations, workspaces and API usage. Because nothing in it belongs to a Claude Platform workspace, the API ignores the `anthropic-workspace-id` header.

The workspaces that this API deals with are Slack workspaces, identified by an API-issued `slws_` ID or by Slack's own ID (`T`, or `E` for an Enterprise Grid). A `wrkspc_` ID has no relation to either.